**Q: I set `downloadDir` on `BetaNodeFilePolicy`, yet the browser's downloads don't land there. Isn't that what the option is for?**

It isn't. In the Anthropic TypeScript SDK browser toolset (`browser_toolset_20260801`), `downloadDir` does not move downloads. It only bounds the download paths the model may see, and only when `exposeDownloadPaths: true` is set.

Choosing where files are saved is up to your driver. Point it at one dedicated download directory, outside every upload root (the directories in `uploadRoots`) and out of reach of the model's other tools. `BetaNodeFilePolicy` compares `downloadDir` with the upload roots as written, ignoring letter case, so pass real paths such as `/task/downloads` and `/task/uploads`, not symlinks.